**My RBAC members response has a weird string like `eyJjdXJzb3IiOiAicmJhY19ncm91cF8wMSJ9` under `next_page`. What am I supposed to do with it?**

That string is a pagination token. In the response of the Claude API's List RBAC Group Members endpoint, `next_page` is either a string token or `null`. To get the following page of members, repeat the request and pass the token as the `page` query parameter:

```
GET /v1/organizations/rbac_groups/{rbac_group_id}/members?page=eyJjdXJzb3IiOiAicmJhY19ncm91cF8wMSJ9
```

Note the two different names: the response field is `next_page`, while the request parameter is `page`. Your code should handle the `null` case, and the separate boolean `has_more` reports whether more results exist in the requested direction. Claude Enterprise organizations are the only ones that can call this endpoint.